# Design note: monitoring a scheduled agent at two levels

Our dashboard watches a scheduled deployment in Claude Managed Agents (beta, header `managed-agents-2026-04-01`). The deployment starts agent sessions on a cron schedule, and we need to answer two separate questions about it.

**Did the trigger work?** Session data cannot answer this, because a failed trigger creates no session. An archived environment or a rate limit on session creation can each block an attempt. The Deployments API writes a deployment run record for every attempt, whatever the outcome, so we base this view on runs.

**What did the agent do?** A successful run yields an active session and carries its `session_id`. From there we follow the session's events through the event stream or webhooks.

**Event flow.** Webhooks deliver the outcome of each scheduled run as Deployment run events, and deployment lifecycle changes as Deployment events. When a `deployment_run` webhook event arrives, the handler does the following:

1. It reads `data.id`, which is the run ID.
2. It fetches the record with `GET /v1/deployment_runs/{deployment_run_id}`.
3. It stores the record and, if a `session_id` is present, begins tracking that session.

**Stored fields.** We keep the whole run object:

| Field | Use in the dashboard |
|---|---|
| `type` | The value `deployment_run` |
| `id` | Run key, such as `drun_01abc124` |
| `deployment_id` | Groups runs by deployment |
| `trigger_context` | For example `{"type": "schedule", "scheduled_at": "2026-05-09T00:00:00Z"}` |
| `session_id` | Link to the session |
| `error` | Failure reason |
| `agent` | Agent type, ID and version |
| `created_at` | Record timestamp |